Beatriz often asks Claude Code why one of her shell aliases misbehaves, and the answer usually lies in her zsh startup file. She is happy for that file to be read and would like to approve it once in advance.

A permission rule handles this. In Claude Code's settings, the `permissions` object has an `allow` list, and a rule in that list pre-approves an action. Beatriz adds a `Read` rule that names the file's path to her personal settings in `~/.claude/settings.json`:

```json
{
  "permissions": {
    "allow": [
      "Read(~/.zshrc)"
    ]
  }
}
```

Claude Code can now read her `.zshrc` without asking. The rule pre-approves that one file read. Since `~/.claude/settings.json` applies to every project she opens, the approval holds no matter which repository she is working in.